**`--format yaml`, with and without `--raw-output`**

`--format yaml` gathers the items of a list, or the events of a stream, into a single YAML list that a YAML parser can load. This applies to `ant`, the CLI for the Claude API. Adding `--raw-output` changes the result for strings picked by `--transform`, the flag that selects fields with a GJSON path: those strings come out as plain lines.

```bash
ant beta:agents list --format yaml
ant beta:agents list --format yaml --raw-output --transform name
```

The first command gives a YAML list of agents (a beta resource), and the second gives agent names line by line.